**Q: How does NRI stage AI adoption? Is there a set sequence?**

Nomura Research Institute (NRI) has developed a three-phase approach, described in Anthropic's case study on the firm's use of Claude in Amazon Bedrock. Phase one applies AI to individual business operations. Phase two integrates AI with enterprise-wide systems. Phase three develops AI-native applications. According to the case study, this progression has enabled NRI to deliver measurable improvements to its client base, which includes top Japanese companies in various industries with global operations.